How many ways can the Anthropic CLI (`ant`) render a Claude API response? There are seven. The default is `auto`, whose output is indented JSON; the alternatives are `json`, `jsonl`, `yaml`, `pretty`, `raw` and the interactive TUI called `explore`. All of them are chosen through one global flag, `--format`. Leaving it off at a terminal sends list and retrieve commands into `explore`, and versions earlier than 2.17.0 did that for `stream` as well.

```sh
ant beta:agents retrieve --agent-id agent_01... --format yaml
```